A product owner, Henrik, hears that a community group has agreed on a change to how Model Context Protocol (MCP) tools return data. He is about to tell his team that the specification will change and that they should start rebuilding.

Agreement inside the MCP Core Primitives Working Group is only the first step for a specification change. The approval path depends on the kind of decision:

- **Additive spec changes** need working group consensus, followed by Core Maintainer approval.
- **Breaking or fundamental spec changes** need consensus, then Core Maintainer approval, plus wider review.
- **Scope expansion**, where the group takes on more than its charter covers, requires Core Maintainer approval.

Henrik should therefore check whether the Core Maintainers have approved the change and, if it breaks existing behaviour or alters something fundamental, whether the wider review has taken place.